**`WarmQuery.close()`**

`close()` is a method on `WarmQuery`, the handle that `startup()` returns in the TypeScript Agent SDK for a subprocess that is already spawned and initialized. It closes that subprocess without sending a prompt, which is how you discard a warm query you no longer need. `WarmQuery` also implements `AsyncDisposable`, so `await using` can clean it up automatically.

```typescript
function discard(warm: WarmQuery) {
  warm.close(); // no prompt is sent
}
```